**Labeling a project three weeks late**

Priya manages a construction bid. Her team worked in a Claude project for three weeks before she attached the job's WBS code, and the spend report shows only a few days of cost under that code.

Project tags on Claude Enterprise aren't retroactive. A tag is a reporting category, such as `cost_code`, with one value per project, and spend counts toward it only from the time it's added. The earlier three weeks never move under the code. Changing a value works the same way: past usage stays under whatever tag the project had at the time. For the next bid, Priya should open the project, click "Add tag" under Tags and pick the value before work starts.

Reporting itself begins when project tags became available to the organization, so earlier dates aren't the full history.